**I want a loop that tails one subagent's output and exits once the agent stops to wait for input. What do I break on? Python SDK, Claude Managed Agents.**

Break on `session.thread_status_idle`, the event that means the thread's agent is awaiting input. In Claude Managed Agents (beta), open the stream for that subagent's session thread and print the `text` blocks of its `agent.message` events:

```python
with client.beta.sessions.threads.events.stream(
    thread.id,
    session_id=session.id,
) as stream:
    for event in stream:
        match event.type:
            case "agent.message":
                for block in event.content:
                    if block.type == "text":
                        print(block.text, end="")
            case "session.thread_status_idle":
                break
```

The thread ID is positional and `session_id` is a keyword argument. This stream doesn't replay earlier events, so messages from before you connected won't print.